Review queues, change boards and release windows keep code waiting even after engineers have adopted Claude Code and are writing it faster. That is the problem Anthropic puts at the opening of a session aimed at organizations whose engineers are already Claude Code users. The session, presented by Anthropic's Applied AI team and available on demand, is the webinar "From Claude Code to an AI-native SDLC", where SDLC means software development lifecycle.